A snapshot of a stock that combines consensus estimates, company fundamentals and price performance is what the LSEG Financial Analytics Plugin produces when a user runs `/research-equity`. Reading IBES consensus figures, analyzing fundamentals and applying valuation metrics are the areas of knowledge that support this kind of work, and the plugin, which uses LSEG financial data and analytics, gathers them in its `equity-research` skill.